**I'm new to Managed Agents and opened the agent builder in the Claude Console. What am I actually going to fill in?**

You fill in an agent definition, which is the configuration that describes your agent. The Console agent builder for Claude Managed Agents, currently in beta, takes you through each field:

* **Model and system prompt:** you choose a model, then write the system prompt in a full-width editor.
* **MCP servers:** remote servers that you add by URL.
* **Tools:** a pre-built agent toolset and MCP tools, which extend what the agent can do.
* **Skills:** Anthropic skills or custom ones from your organization's library.

Those four groups are what the visual interface covers, so following it from field to field gives you a configured agent to test.